Anthropic's Enterprise AI Transformation Guide for Retail says a content generation pilot builds operational confidence because all content requires approval before going live, quality can be A/B tested against human baselines, and teams can start with low-stakes categories before touching hero products or brand campaigns. As value, the guide claims that content teams produce descriptions faster while keeping a consistent brand voice across thousands of SKUs (individual product items). It also says creative resources shift from repetitive catalog work to strategic campaigns and that time-to-market accelerates for new product launches.